**Q: How do I launch the student onboarding in the legal-clinic plugin, and is there a shorter version?**

In the legal-clinic plugin from Anthropic's anthropics/claude-for-legal repository, the full walkthrough starts with this command:

```
/legal-clinic:ramp
```

Adding the `--card` flag generates the one-page reference card:

```
/legal-clinic:ramp --card
```

The ramp skill, which onboards new law clinic students, is meant for two kinds of occasion. One is when a new clinic student says something like "onboard me", "I'm new to the clinic" or "getting started". The other is the start of each semester, when a new group of students arrives and needs to learn the clinic's procedures and tools.